**I got an access token, but I'm still seeing a 403 with `api_key_sensitive_actions_disabled`. What am I missing?**

That value in the response's `error.details.error_code` means the Admin API received an API key for a *sensitive action*, a request in a Claude Console organization that can change access, weaken protections, or move data. Since you already have a token, check whether `ANTHROPIC_API_KEY` is still set. When both a key and an access token are set, the SDK and the `ant` CLI send the key.

Clear the variable in your shell:

```bash
unset ANTHROPIC_API_KEY
```

Then repeat the request so that it goes out with the access token.